**Telling code-made calls from direct calls**

An async tool loop on the Claude Messages API has to decide, for every tool call, whether it may reply right away with `status: "running"` and deliver the outcome later. That reply is off limits for calls that come from Claude's code through programmatic tool calling, which must be answered with a final result. The origin of a call is recorded in the `tool_use` block itself. Look at its `caller` field: a value that names code execution identifies a call made by Claude's code.